**`async_mcp_tool` converts; the tool runner executes**

`async_mcp_tool(tool, mcp_client)` is a Python helper in `anthropic.lib.tools.mcp`. Each call turns a single Model Context Protocol (MCP) tool into a Claude API tool, so it is applied to every tool in a list. The results go to the Anthropic SDK's tool runner, which handles tool execution automatically. Below, `client` is an `AsyncAnthropic()` instance and `mcp_client` is an initialized MCP session.

```python
from anthropic.lib.tools.mcp import async_mcp_tool

tools_result = await mcp_client.list_tools()
runner = client.beta.messages.tool_runner(
    model="claude-opus-5-6",
    max_tokens=1024,
    messages=[{"role": "user", "content": "Which files changed today?"}],
    tools=[async_mcp_tool(tool, mcp_client) for tool in tools_result.tools],
)
final_message = await runner.until_done()
```